`anthropic-version: 2026-10-21` is what the Claude API's version header looks like on the wire. The header name is `anthropic-version`, and its value is a dated API version that selects which version of the API handles the call. Sending it is mandatory on API requests.

```
anthropic-version: 2026-10-21
```

Anthropic's client SDK sets this header on the developer's behalf, so an application built on the SDK does not have to add the line itself. Code that builds its own HTTP requests does have to include it.